The `tenant` claim offers a second way to tie a workload authorization grant to a customer, alongside the issuer URL in `iss`. For Claude Managed Agents (where these agent-identity JWTs are in beta, by request), each customer has a unique issuer URL. Some other issuers serve many customers and distinguish them by `tenant`. For that reason, consider having your authorization server require `tenant` to match the customer as well.